**Declining an unexpected artifact invitation and blocking the sender**

An invitation to a Claude artifact may arrive by email (a beta feature) from someone you didn't expect. One action turns it down and stops that person from inviting you again, without telling them. It has both effects only when you're signed in with the address that received the invitation. Once signed in that way, click "Didn't expect this? Report this invitation" on the invitation page, or click "Report this invitation" in the email itself.